An engineer maintains a gateway for a fleet of customer support bots. To slim responses from the Claude API, it discards content blocks with no text and response fields it doesn't know. The bots then store incomplete assistant turns.

On Claude models with preserved thinking, a thinking block whose text is empty is still complete: its `signature` holds the reasoning in encrypted form. Callers are expected to send back the whole `content` array of each response, in order, empty-text thinking blocks included. A bot can't do that if the gateway filtered those blocks out first.

A library, proxy, or gateway should return two things to the caller that such a cleanup would drop:

- thinking blocks whose text is empty
- the `input_transformations` array

The engineer should exempt both from the gateway's response filter.